# Decision guide: where should your MCP server run?

The right setup for an MCP server follows from who needs it and which app they use.

**Only you, working in Claude Code.** Keep the server local. With the MCP Python SDK, calling `mcp.run()` without a transport argument selects stdio (standard input and output), and Claude Code starts the server on your computer each session. Nobody else can use it.

**Only you, but rehearsing for hosting.** Use Streamable HTTP, the transport where you start the server yourself and an app connects to its URL. Running on your own computer, it is still private to you. Claude Code can connect because it runs on the same machine.

**You, from the Claude app.** A localhost URL won't work. The Claude app makes its connections to remote MCP servers from Anthropic's cloud rather than from your computer, so localhost is out of its reach. It needs a public HTTPS URL.

**Other people, on the web or on phones.** A browser page or phone app has no way to start a server on someone's computer. Run the server over HTTP, add sign-in, and host it at a public HTTPS URL. From there, both Claude Code and the Claude app can connect from other computers, and many people can share the server.

| Setup | Who starts it | Who can use it |
|---|---|---|
| stdio | Claude Code, per session | You |
| Streamable HTTP on your computer | You | You |
| Streamable HTTP on a hosting service | You | Many people |

When choosing the public URL, remember that the Claude app, unlike Claude Code, connects only on the standard HTTPS port. Write the URL with its path and without a port number, as in `https://rooms.example.com/mcp`.